Three tools can carry a first question to Claude: cURL, the `ant` CLI (the Claude API's command-line tool), or a few lines of code using an Anthropic SDK. Whichever you pick, the request needs a credential, which you get by signing in with `ant` or by creating an API key. Both options come after the very first step, which is opening https://platform.claude.com/ to create or sign in to a Claude Console account.